# Who handles fallback credit, and when

Retrying a refused conversation on a second Claude model means writing that conversation into the second model's prompt cache. Fallback credit, a beta feature, lets the part that the first model read from cache be billed at the read price. How much work this takes depends on the way the request was made.

With server-side fallback or client-side fallback, the credit is applied for you. The feature asks something of a developer in just one situation, which is a retry written by hand. There are two duties in that case: send the `fallback-credit-2026-07-01` beta header on both the first request and the retry, and place the refusal's `fallback_credit_token` on the retry.

Several kinds of traffic fall outside this arrangement:

- **Managed Agents.** Fallback credit exists on the Messages API alone, and Managed Agents don't offer it.
- **Batch processing.** Batched requests are never given a token, and they can't spend one.
- **Resumable Messages.** Turning on `resumption` forbids `fallback_credit_token` on that request. A refusal under `resumption` leaves `fallback_credit_token` and `fallback_has_prefill_claim` (the flag that says a partial answer can be continued) as `null`. The same credit comes through the resumption token.
- **Retries that set `fallbacks`.** A retry that carries the token has to leave that parameter out.

Consider an application with a live chat path on the Messages API, a nightly batch job, and a Managed Agents deployment. Of the three, only the chat path can redeem a `fallback_credit_token`, and it needs token-handling code only if it uses custom retry logic without `resumption`.